`items.traces.endpoint_url` is the full URL that the API posts traces to for a telemetry destination, returned exactly as registered. It is a read-only String in the `anthropic_beta_telemetry_destinations` data source of the Anthropic Terraform provider. The value is `null` if the destination doesn't have such a URL. In that case the API takes the destination's own `endpoint_url`, the base URL of its OTLP/HTTP endpoint, and posts traces there with `/v1/traces` appended.